**Q: I read Anthropic's Consumer Terms of Service and Privacy Policy carefully. Now my employer has put me on Claude Enterprise. Those same documents cover my work account, right?**

Not where Anthropic acts as the data processor. For Claude for Work, meaning Team or Enterprise plans, the Consumer Terms of Service and the Privacy Policy do not apply to use of the plan in that role. Anthropic's Privacy Policy has a different scope here: it describes how Anthropic collects, uses, and shares personal information when it acts as a data controller in providing the Claude services to your organization.

Your use of the work account is governed by the agreement between Anthropic and your organization. For details, ask your Primary Owner, whom the organization designated to manage Work accounts and their data.